**In my experience every beta feature comes with its own header string. What's the one for async tools in Claude Managed Agents, something with "async" in the name?**

That pattern doesn't hold here. Exactly one beta header is required for async tools in Claude Managed Agents, and it is `managed-agents-2026-04-01`. No separate async-specific header is listed.

A beta header gives your requests access to experimental features before they join the standard API. What turns async tools on is a session setting: you set `async_tools` to `{"type": "enabled"}` when you create the session. With it, the agent can keep working and respond to your messages while its tool calls run. The feature is in beta and is available on select models.